Editors at a trade magazine for the shipping industry use a research helper, built on the Claude API, that turns long port reports into briefing paragraphs. Their workaround for trust is slow. An intern rereads each report from start to finish, hunting for where every tonnage figure or date came from, and sometimes finds that it came from nowhere.

A statement like that, made up but presented as fact, is a hallucination. Verifying claims with citations is one of the techniques for minimizing hallucinations in what Claude produces. Each claim in the briefing is paired with a citation that points to its support, and the claim is then checked against what was cited. A claim with no supporting passage stands out and can be pulled.

Citations are one technique of several. Allowing Claude to express uncertainty and grounding its responses in direct quotes serve the same goal.